**Moving between devices and the cloud with Claude Code**

Suppose a Claude Code session is running locally and you want to carry on with it from a different device. The command that allows this is `/remote-control`. In the other situation, the session lives in the cloud and you want it in the terminal in front of you; bring it there with `/teleport`. Choose by where the session is now: local points to `/remote-control`, cloud points to `/teleport`.